**Limiting spend when a Managed Agents session runs many agents**

Every agent in a workflow run, the background execution of a dynamic workflow, uses tokens, so you may want a ceiling on cost. Claude Managed Agents (beta) provides one that covers the whole session, runs included: the session budget. Decide on it up front, since it can only be added at session creation, and express it in cents ("500" means $5). Hitting the ceiling pauses runs. Raising or removing the budget lets them continue, except for runs that an interrupt paused as well. Amazon Bedrock lacks the `multiagent_20261001` type that workflow runs depend on.